**Search result citations and how they are triggered**

Search result citations are references in a Claude Messages API response that link a statement to a `search_result` block you supplied. Supported models such as `claude-opus-5-6` and `claude-sonnet-5` add them automatically whenever the answer uses information from those blocks, and the delivery method makes no difference: a tool result and a user message both work. The condition is that the blocks have `"citations": {"enabled": true}`, since the default is off. One exception matters: a prompt that asks for only JSON might produce a response with few or no citations.